A platform engineer, Olu, has to host one integration in the cloud so that many colleagues and a web application can connect to it at the same time. He needs to choose how clients will talk to the server, which MCP calls the transport. The mcp-builder skill's best practices reference in Anthropic's anthropics/skills repository points to streamable HTTP for remote servers, web services and multi-client scenarios. It communicates in both directions over HTTP, supports several simultaneous clients, can be deployed as a web service, and lets the server send notifications to clients. The reference names three situations for using it: serving multiple clients simultaneously, deploying as a cloud service, and integrating with web applications. Olu's project fits all three.